**Questions and answers: becoming a tenant administrator in Claude for Government**

*What is a tenant administrator?*
A tenant administrator manages an agency's overall Claude for Government deployment across every organization. These are the only people who can open the tenant admin portal.

*How do I get tenant-level access?*
Ask an existing tenant administrator. That person adds you on the **Admins** page of the tenant admin portal, which is the page that governs who has access to the portal.

*I already hold a role in one of our organizations. Does that count?*
It does not. The list of tenant administrators is kept separately from any role held inside an organization.

*Our tenant is brand new. Where do I start?*
Use the setup wizard, which guides you step by step through setting up a new tenant. The way in is the **Resume setup** banner above the navigation.

*How long does the Resume setup banner stay visible?*
It appears until the tenant is fully set up, so it remains your route to the wizard for as long as setup is incomplete.

*I am the only tenant administrator so far. Should I change that?*
Yes. As part of first-time setup, add at least one more tenant administrator on the **Admins** page so that someone besides you has tenant-level access. New tenant administrators are added by existing ones, so with a second person on the list, colleagues who need access have more than one person to ask.